**While the switch to our own EFS bucket is still rolling out, where does the workspace's data end up? Same answer for every workspace?**

Not quite the same. In general, until a change to customer-owned storage takes effect under Enterprise Frontier Safeguards (EFS, in beta), the workspace's Sealed Safety Data might go to Anthropic-managed storage rather than your bucket. That's why you send only test requests until new objects arrive and 10 more minutes pass.

Claude Platform has one exception: an existing workspace on Legacy Zero Data Retention (ZDR) that gets its first bucket. Until the change takes effect, Anthropic retains no more of that workspace's data than it would on Legacy ZDR. The exception needs all three conditions: Claude Platform, an existing Legacy ZDR workspace, and a first bucket.